**If I've set `agent` in `settings.json`, do sessions I dispatch from `claude agents` pick it up? And can I override it?**

Both work as of Claude Code 2.1.157. That release made `claude agents`, the view from which you dispatch background sessions, honor the `agent` field in `settings.json` for the sessions it dispatches. When you want a different agent from the one named in your settings, use the override flag:

```
--agent <name>
```

The flag takes priority over the `agent` value in `settings.json`, so the settings field serves as the default for dispatched sessions.